A team that reaches Claude through a partner-operated platform should look to that partner for retirement timing, since each partner decides its own schedule. A team on an Anthropic-operated platform follows Anthropic's status instead. One model where this matters is Claude Sonnet 4.5, which Anthropic has retired on the platforms it runs. Developers who depended on it there can find the date and a suggested replacement on the Model deprecations page.